**I assumed my original container is unaffected when the extra tunnel client fails during a connect token switch. It started with the old token, so it keeps it, right? (Claude Enterprise MCP tunnel, Docker Compose.)**

Only until it restarts. On Docker Compose, the switch briefly runs a second tunnel client that reads the new token. If that second client fails, the old tunnel client keeps serving.

However, a tunnel client reads the connect token at startup, and the first step of the switch already replaced the contents of `data/connect-token` with the new token. A restart makes the old client read that stored token, not the one it started with. Remove the failed second client, and if you can't correct the cause immediately, store the old token in `data/connect-token` again.